**Is there a Claude plugin that works with my ad accounts, like Google and Meta?**

Ads by Markifact is one such plugin. It is made by Markifact and appears in the Claude marketplace. The plugin brings Google Ads, Meta Ads, TikTok Ads, LinkedIn Ads and Microsoft Ads into Claude, and its listing puts the total coverage at 50+ platforms. Those five are the ad platforms that Markifact's listing calls out by name, so a marketer who advertises on Google and Meta would find both among them. The marketplace page for Ads by Markifact has an "Add to Claude" button for adding the plugin.